Sasha keeps the company's proxy address and certificate paths in a Claude Code settings file. When he starts a session that runs on Anthropic's infrastructure, those values have no effect.

That is by design for an Anthropic-hosted cloud session, no matter where it is started. When they come from the `env` block of a settings file, Claude Code ignores the proxy variables (such as `HTTPS_PROXY`, `HTTP_PROXY` and `NO_PROXY`) along with these six:

* `CLAUDE_CODE_CLIENT_CERT`
* `CLAUDE_CODE_CLIENT_KEY`
* `CLAUDE_CODE_CLIENT_KEY_PASSPHRASE`
* `NODE_EXTRA_CA_CERTS`
* `NODE_TLS_REJECT_UNAUTHORIZED`
* `CLAUDE_CODE_OAUTH_SCOPES`

The first three supply the client certificate, key and passphrase for mutual TLS (mTLS), and `NODE_EXTRA_CA_CERTS` points to a custom Certificate Authority file. Editing any of these `env` entries in a settings file won't change how Sasha's cloud session connects.